Luis edits a travel site about rail journeys, and rival sites keep appearing in unpaid search results for phrases where his pages are absent or barely visible. With a small writing team, he has to choose which of those phrases to tackle first.

For this, the Semrush Skills - Automations.app plugin in the Claude marketplace offers `semrush-keyword-gap`. The skill plans Semrush Keyword Gap comparisons and prioritizes missing or weak terms against relevant organic competitors. Organic competitors are sites competing in unpaid search results.

Both halves of Luis's problem are covered, since phrases where his site is absent are missing terms and phrases where it barely shows are weak ones. The comparison is made against relevant organic competitors, which in his case means the rival rail travel sites. The prioritized terms give his writers an order of work.